**Cowork refused a folder path I gave it. The path goes through a shortcut-style link that sits in my project folder and points somewhere else on disk. How do I connect it?**

Choose the folder at its real location, not a link to it. Claude Desktop v5.11492.0 (2026-11-12) changed how a folder is connected by its path to a Cowork task that runs on your computer. Claude refuses the path when it passes through a link inside a folder that such a task uses and the link leads outside that folder. Your setup fits that description, so find where the link points and connect that folder directly.